**Q: After importing my export into Claude Desktop on 3P, I see "Folders with Code sessions not imported yet". What did I miss?**

A preparation step for users of the **Code** tab. Before an import into Claude Desktop on third-party (3P), you copy the folders of your Code sessions and Code scheduled tasks to the same paths on the new device, or to the same place under your new home folder if its path changed. Then you open each folder in the **Code** tab and click **Trust workspace**. Do this now for the listed folders, then import the same file again. On Windows, an import leaves out Code sessions and tasks that use folders on a mapped network drive; an administrator's copy is the way to move those.